**Comparison: ABC Legal's general feedback loop and Docketly's "deliveries-as-code"**

Anthropic's August 17, 2026 customer story on Claude Managed Agents describes a self-improving agent loop at ABC Legal, a U.S.-based legal document delivery company, and gives one example of it. The example is "deliveries-as-code," CTO Brandon Fuller's agentic system for tuning how work gets routed, which started at Docketly, ABC Legal's 50-person sister company.

| | General loop | Deliveries-as-code |
|---|---|---|
| Number of agents | Three roles | Four agents |
| What people react to | The Initial Agent's work, done usually in real time with an audit trail of each action | A weekly verdict that an agent posts to Slack |
| Harvester | Runs hourly or daily; each thread reply or emoji reaction becomes a labeled data point | Turns reactions into labels |
| Tuner | Runs weekly; drafts a prompt or config change, leaving model weights alone | Opens a pull request on the YAML |
| Human part | Reviews and merges the pull request | Reviews and approves, the loop's only manual step |

The fourth Docketly agent pushes merged config to the production database and executes only what a human has already reviewed and approved. The thing being tuned is a delivery's ruleset for routing and handling. About 145 rulesets exist, each a single YAML file in git, so tuning one means editing a file and opening a pull request rather than changing a record in an admin screen. A reaction flagging a mis-routed delivery can become a merged routing change within the week.

In ABC Legal's deployment, the feedback loop on outcomes belongs to the company, along with the prompt, tool list, trigger logic and audit trail. Anthropic's managed infrastructure owns the execution loop, sessions, memory, console and models.